**Q: Surely common Python libraries are always present where Agent Skills run, so naming them in the Skill is redundant?**

That assumption is unsafe: a Skill should never take for granted that a package is available. A vague line such as "Use the pdf library to process the file" assumes installation. State the dependency explicitly and show how to use it:

````markdown
Install required package: `pip install pypdf`

Then use it:
```python
from pypdf import PdfReader
reader = PdfReader("file.pdf")
```
````

The platform also matters. On claude.ai, Skills can install packages from npm and PyPI. On the Claude API, the code execution environment has no network access and no runtime package installation, so verify that the package is already available there.